Adding up what each helper spent seemed the natural way to price a job at a crossword-construction service, where several agents work in parallel on grid, clues and checking. Yet the developer's sum never quite equals the figure on the session itself.

This is expected in Claude Managed Agents (beta). In a multiagent session, each session thread has its own `usage` with `list_cost` and `active_seconds`. Those thread figures are rounded independently, and they leave out the session's running-time cost, so their total doesn't exactly match the session's. The session's `usage.list_cost` is the authoritative number:

```json
"list_cost": {
  "amount": "187",
  "currency": "USD"
}
```

The amount is a whole number of cents in a string, priced at public list rates, so `"187"` is $1.87. The service should fetch the session after it goes idle and record that value.